So that an unresolved question never halts a translation batch, Anthropic's Claude Code Migration Kit gives implementers a mechanical way to port disputed sites: use the target language's most conservative representation and leave a greppable TODO marker. The marker keeps the open question searchable in the code. The kit's gap inventory prompt requires this deterministic treatment for every inventory row whose status is UNKNOWN, meaning it remained contested after review.